**Q: Forty edits to one agreement. How does the resume-generator demo's docx skill suggest splitting them up?**

For tracked changes, the docx skill in the resume-generator demo (anthropics/claude-agent-sdk-demos) puts 3-10 related changes in each batch and offers four ways to organize the batches:

- **By document section**, for example "Batch 1: Section 2 amendments" or "Termination clause".
- **By change type**, for example "Date corrections" or "Party name changes".
- **By complexity**, starting with simple text replacements and then tackling complex structural changes.
- **Sequentially by proximity**, for example "Batch 1: Pages 1-3" followed by "Batch 2: Pages 4-6".

Whichever grouping Claude picks, the changes in one batch are implemented together in a single script.